**Q: Every time I open a new chat with Claude I end up retyping how I want my reports done, then fixing the generic draft anyway. Is there a way to stop repeating myself?**

Yes, use Skills. A skill in Claude is a package of the approach you've already proven for a task: your standards, the structure that works for you, and examples of what you want. You put it together once. After that, Claude recognizes a matching situation, loads your approach and applies it automatically in any chat, so you no longer re-explain standards or rework generic output in each conversation.

Skills are available on Free, Pro, Max, Ultra, Team and Enterprise plans, and they need the Code execution and file creation setting turned on.